# Four misconceptions about the cost of compaction

Threshold compaction, in beta on the Claude Messages API under the header `compact-2026-01-12`, replaces older context with a summary (a `compaction` block) when input tokens reach a trigger. These beliefs about its cost are mistaken.

**"A cached system prompt always survives compaction."** The summary is new content that must be written to the prompt cache. With no extra breakpoint, the cached system prompt is invalidated too and gets re-cached along with the summary. A `cache_control` breakpoint at the end of the system prompt prevents this: the prompt is read from cache and only the summary becomes a new entry, however many compactions follow.

**"Summaries cannot be cached."** The block takes a breakpoint of its own:

```json
{
  "role": "assistant",
  "content": [
    {
      "type": "compaction",
      "content": "[summary text]",
      "cache_control": { "type": "ephemeral" }
    }
  ]
}
```

**"Each request containing the block pays for compaction again."** Passing back a block from an earlier response carries no additional compaction cost. A `compaction` entry shows up in `usage.iterations` only for a request that triggers a new summary. The array itself is on every response while the beta is enabled, so its presence proves nothing about whether compaction ran.

**"The top-level token counts are the bill."** They are accurate for a request that merely re-applies a block, but too low for one that writes a summary. `usage.input_tokens` and `usage.output_tokens` sum the non-compaction iterations and skip the additional sampling step, which is billed and counts against rate limits. Cost tracking and usage audits should aggregate over all of `usage.iterations`.